**Reference card: `evaluated_permission` in Claude Managed Agents sessions with async tools**

With async tools enabled at session creation, the agent's tool calls come from scripts that the agent writes and Anthropic's servers run. Your client never receives an event containing a script. It works from the usual per-call events, and the `evaluated_permission` field on a tool-use event tells it what to do.

| Value | Event | Client action |
|---|---|---|
| `allow` | `agent.custom_tool_use` | Start the custom tool at once. |
| `ask` | any tool-use event | Allow or deny the call. For an allowed custom tool, start it when the server echoes the confirmation. |
| `deny` | a tool-use event | Don't run the call. |

A custom tool is one that your code runs. The `ask` row has two stages for such a tool: deciding is the first, and the echo releases the second. In the Python SDK the decision is sent like this:

```python
client.beta.sessions.events.send(
    session.id,
    events=[{
        "type": "user.tool_confirmation",
        "tool_use_id": call.id,
        "result": "allow",  # or "deny"
    }],
)
```

Here `call` is the tool-use event. Sending this does not yet mean the tool should start; hold the call until the confirmation comes back from the server.

**Timing rules**

- Answers are accepted while the session is `running`, so no idle is needed first.
- Order is free. A quick third call can be answered ahead of a slow first one.
- Batching is a mistake. Suppose a client expects five lookups and waits to collect them all before replying. The server can withhold a call until other calls have been answered, so the fifth may not arrive while the first four sit unanswered.